**Only `active` is shared between the EFS status levels**

Four distinct words describe a customer's Enterprise Frontier Safeguards (EFS) state on Claude Platform, and just one applies at both levels. `pending` and `rejected` belong only to the overall `status`. `inactive` belongs only to the `status` of an individual entry under `features`. `active` can appear in either place. Both levels live in the `programs.efs` object of the customer's user profile. A developer searching the API reference for its definition finds it on `user_profiles`, under the name `user_profile_efs_program`.